**Four things Claude needs to know about two environments**

General-purpose computation belongs in Anthropic's sandbox, through `code_execution`. Anything touching the user's local system, files or data belongs to a client-provided tool such as bash. Variables, files and state stay in the environment where they were made. A result needed on the other side has to be written explicitly into a later tool call. When a Claude API application offers the code execution tool alongside its own execution tools, these four statements are what its system prompt should contain.